Calling the function and sending back its output are both your client's job for custom tools in Claude Managed Agents (beta), unlike the Claude Agent SDK, which handles dispatch itself. Each time an `agent.custom_tool_use` event arrives, a Python client runs something like `result = get_weather(**event.input)`. It then passes `client.beta.sessions.events.send` an event whose `custom_tool_use_id` is `event.id` and whose `content` is `[{"type": "text", "text": result}]`. The `type` of that reply is `user.custom_tool_result`.